Whether an agent's commands share the node's kernel depends on the runtime chosen for sandboxes in self-hosted Claude Managed Agents on Kubernetes. In an ordinary container, the commands share that kernel, and this is how sandboxes behave under `runc`, the standard container runtime. To keep agents' commands separate from the kernel, the deployment needs a sandboxed runtime. The two choices for that role are gVisor and Kata, and Anthropic recommends picking one of them.